Two colleagues at a design agency compare screens. Both are locked out of Claude Code over an expired Anthropic credential profile, but their messages open differently and they can't see why.

The opening words show how Claude Code found the profile. Bram's begins `Anthropic profile login expired`, the form shown when the profile was selected with `ANTHROPIC_PROFILE`. Yuki's begins `Login expired`, which means Claude Code discovered the profile in her configuration directory and its auth mode is `user_oauth`.

Yuki runs `/login`. A working `/login` takes precedence over a discovered profile, so Claude Code then authenticates with her claude.ai account.

Older versions worded the discovered case differently. From v2.1.234 until v2.1.277 it also began `Anthropic profile login expired` while offering `/login`, and before v2.1.234 it used the `Re-authenticate your Anthropic profile` form.